**An old script that parks input on descriptor 4**

Before upgrading his fleet, Bogdan rereads a launch script he wrote months ago for his company's data team. It stores the process's input with `exec 4<&0` before starting Claude Code in the background. Some of his hosts will stay on an older version for a while, so he needs one script that suits both.

His fleet serves a Claude Code self-hosted environment (public beta on Team and Enterprise plans), where the runner starts this wrapper in place of the Claude Code binary. Runners on Claude Code v2.1.309 or later reserve file descriptors 4 and 5 for the child, and a wrapper must not close or reuse either. Descriptor 3 is already taken for the child's activity signals. Bogdan should move to a descriptor from 6 to 9, a range that earlier versions also leave free:

```bash
exec 9<&0
"$CLAUDE_RUNNER_CLAUDE_BIN" "$@" <&9 9<&- &
```